A script that updates records on an outside service can run from start to finish in a Claude Managed Agents (beta) sandbox without anyone approving it. With `unrestricted` networking on the cloud environment, the agent's `bash` tool can post data, submit forms and call APIs on external sites, and no step pauses these requests in the default setup. The reason is the permission policy that the agent toolset starts with, which lets `bash` commands execute unapproved. That default is `always_allow`.